An open-source maintainer, Diego, is publishing a Claude Code plugin whose server needs an API key and a database address. Both values differ for every person who installs it.

Model Context Protocol (MCP) configurations in Claude Code plugins can pull variables from the user's shell. The plugin-dev mcp-integration skill shows this with an `env` block:

```json
{
  "env": {
    "API_KEY": "${MY_API_KEY}",
    "DATABASE_URL": "${DB_URL}"
  }
}
```

Here `API_KEY` takes its value from the shell variable `MY_API_KEY`, and `DATABASE_URL` takes its value from `DB_URL`. Diego writes only the variable references, and each user's shell supplies the real values. The skill attaches a best practice to this: document all required environment variables in the plugin README. For this configuration, Diego's README names `MY_API_KEY` and `DB_URL`.